**404, 409 and 413 on the Claude API**

These three statuses cover resource and size problems:

- **404 `not_found_error`:** the requested resource wasn't found. Check the endpoint path and any resource IDs in the URL.
- **409 `conflict_error`:** the request conflicts with a resource's current state, for example after a concurrent modification or when a value that must be unique is already in use. Resolve the conflict, then retry.
- **413 `request_too_large`:** the request exceeds the maximum number of bytes allowed for its endpoint.